**`timeout_error` on a paused workflow run**

`timeout_error` ends a dynamic workflow run in Claude Managed Agents (beta) that outlives its lifetime, 24 hours by default. A pause might not stop that lifetime from passing, so a run that stays paused can end this way. When a run ends while paused, `workflow_run.status_ended` arrives with no `status_running` before it; read it as the end of the pause too. Interrupting during a budget pause ends no run, and no second `workflow_run.status_idle` follows, because the runs are already paused.